**The Claude Code native installer's version argument**

The Claude Code native installer takes one optional argument that decides what gets installed. The argument is either an exact version number, such as `2.1.89`, or the name of a release channel, `latest` or `stable`. Run without an argument, the installer puts the latest version on the machine. A channel named at install time also carries forward: it becomes the default channel that Claude Code follows for auto-updates.

```bash
curl -fsSL https://claude.ai/install.sh | bash -s stable
```

This macOS, Linux, or WSL command installs the stable version and makes `stable` the auto-update default.